Files for a ferry operator's timetable connector are scattered across a developer's home folder, and he wants one tidy place for them. A Claude Enterprise MCP tunnel deployed with Docker Compose uses a single deployment directory, `mcp-tunnel`:

```
mcp-tunnel/
  .env
  docker-compose.yaml
  config/
    mcp-proxy.yaml
    tunnel-client.yaml
  data/
```

He creates it with `mkdir -p mcp-tunnel/config && cd mcp-tunnel` and stays there, since the remaining setup commands run from this directory. The two files in `config` configure the stack's proxy and its tunnel client.

One check comes first. If this Linux host already runs a tunnel stack from a directory named `mcp-tunnel`, he must pick another install name. A second install under the same name replaces the existing stack's containers and can overwrite its files.